Building modified immune cells is what a rotation student in an immunology group loves doing. Someone suggested she have her T cells produce GLP-1 (glucagon-like peptide-1), but she is unsure it suits them. In its GLP-1 case study, the Parameter Fixation Strategy, from the scientific-problem-selection skill in Anthropic's Bio-Research plugin, offers a framing for her: fix the engineered T cell and let the application float. That points to local-acting peptides, namely cytokines, chemokines and growth factors, for oncology, autoimmunity or regeneration. The skill considers GLP-1 suboptimal here because it doesn't leverage the T cell's natural capabilities. It says this framing is best for a trainee in an immunology or cell engineering lab.